An operations lead at a furniture wholesaler, Marguerite, has been burned by automated jobs that ran out of sight. Before adopting anything new, she asks whether she could start a job, stop it, and look at what it did.

She is evaluating CodeWords, a Claude marketplace plugin that, by its listing's description, builds, deploys, and runs automation workflows from conversation. Five of the tools it provides have "workflow" in their names: `run_workflow`, `cancel_workflow`, `get_workflow_requests`, `get_workflow_logs`, and `get_workflow_output`.

Set against her three questions, the names sort neatly. Starting corresponds to `run_workflow` and stopping to `cancel_workflow`. The three tools that begin with `get_workflow_` cover looking: one is named for requests, one for logs, and one for output. Marguerite can find all five in the tool list on the CodeWords page at claude.com/marketplace/plugins/codewords.